**How to load data and define a Cohort with the Faraday connector for Claude**

These steps use the Faraday connector from the Claude marketplace, through which Claude configures an account on the Faraday customer context platform in response to plain-language requests.

1. **Authorize access.** On first use, Claude opens a browser. Sign in to Faraday there and authorize access. The connector relies on OAuth 2.0, and no API keys are stored in Claude.

2. **Wire up a Connection.** Tell Claude where the customer, order or event data lives. Connections cover warehouses, cloud storage, SaaS sources and hosted CSVs. The connector's tools include `create_connection` and `create_upload`.

3. **Map the columns with a Dataset.** A Dataset turns source columns into per-person Traits and event Streams. The tools named for these objects are `create_dataset`, `create_trait` and `create_stream`.

4. **Describe the population.** Faraday calls a defined population a Cohort. Claude builds it from behavioral and demographic predicates and can draw on Faraday's consumer-data catalog while doing so. The tool that carries this name is `create_cohort`.

The connector's create tools extend past these steps. For the objects used in modeling there are `create_outcome`, `create_persona_set` and `create_recommender`, and the objects used in delivery have `create_scope` and `create_target`. The tool list further includes `create_account`, `create_attribute`, `create_market_opportunity_analysis`, `create_place`, `create_use_case` and `create_webhook_endpoint`. All tools that begin with `create_` are write tools, which means that running one changes the Faraday account.